During live charity auctions, a bidding app generates a one-line caption for each new bid on the big screen. Captions that arrive late are useless, and the developer needs to know which model responds soonest.

Claude's comparative latency ratings give the ordering. Claude Haiku 5.5 is rated Fastest, Claude Sonnet 5.6 is Fast, and Claude Opus 5.6 and Claude Fable 5.2 are both Moderate. For the caption feed, Claude Haiku 5.5 is the natural first choice.

These labels rank models relative to the current lineup and are not timings. The delay the audience actually sees depends on three more things: prompt length, output length, and thinking effort, which is the setting that steers how much the model thinks. Sending only the latest bid instead of the full auction history, and asking for a single line, addresses the first two.